**Code review: packaging a local MCP server as a Claude Desktop extension**

A pull request packages a Node.js stdio MCP server as an MCP Bundle (`.mcpb`), the zip format that Claude Desktop installs in a single click. It adds this build script and one image, `icon.jpg`, which measures 128×128px.

```bash
npm install -g @anthropic-ai/mcpb
mcpb pack
```

**Blocking: there is no `manifest.json`.** The branch contains no manifest and the script never creates one. Every MCPB requires this file, which states what the bundle does, how to run it, the tools it offers and the configuration it needs. Run `mcpb init` to generate it before packing.

**Blocking: the icon fails two requirements.** The format must be PNG with transparency, which rules out the JPEG. The size is also under the 256×256px minimum. Re-export it at 512×512px, the recommended size.

**Suggestion: consider icon variants.** The artwork is dark line art. A bundle may include several icons, covering different sizes as well as light and dark themes, and the icons section of the MCPB Manifest Spec shows the variant syntax.

**Suggestion: declare the settings in the manifest.** The pull request description says that users need to supply an API key and pick several project folders. Define these in a `user_config` section of `manifest.json` so that Claude Desktop builds the settings UI. Read the user configuration section of the MCPB Manifest Spec first: sensitive-data handling is relevant to the key and multi-select patterns to the folders, and it also lists the schema, configuration types and validation constraints.